# Troubleshooting: a Claude Code plugin is missing commands or vendored files

Two Claude Code plugin problems show up as something absent. Check which description matches.

## The `commands` directory has nothing in it

**Symptom.** The session prints nothing about the problem, and the **Errors** tab stays clear of it. The only record is in the log that `claude --debug` writes to `~/.claude/debug/<session-id>.txt`, where plugin load leaves this line:

```text
Warning: No commands found in plugin <name> custom directory: <path>. Expected .md files or SKILL.md in subdirectories.
```

**Cause.** The plugin's manifest sets a `commands` path, and that path exists, but it contains no `.md` files and none of its subdirectories contains a `SKILL.md`.

**Fix.** Put the command files in that directory, or delete the path from the manifest.

## A git submodule's directory is empty after install

**Symptom.** The plugin sits at the root of its marketplace (the catalog Claude Code installs plugins from) and runs or reads a file from a git submodule of that repository. Once installed, the submodule's directory has no files.

**Cause.** Claude Code fetches only the submodules that hold plugin files when it clones a marketplace. For a root plugin, it works out which those are from the paths in the plugin's configuration and from the text of the plugin's files. A path that a script assembles while running is invisible to that check. Versions before v2.1.295 fetched every submodule, so the directory was populated then.

**Fix.** Spell out one complete path into the submodule somewhere Claude Code can read it. A hook command works:

```text
${CLAUDE_PLUGIN_ROOT}/vendor/tool/run.sh
```

With such a path present, Claude Code fetches all of the repository's submodules for that plugin.